A freelance project manager juggles five clients and keeps losing track of who promised what. Her notes are scattered, her memory is stretched, and she has no budget for another subscription. She wants something inside Claude that holds her working context for her.

One option is Unpaid Intern, a plugin on the Claude marketplace at claude.com/marketplace/plugins/unpaid-intern. Its listing describes it as "a free second brain for work." The phrase refers to a store of working knowledge kept outside one's head: the listing says the plugin keeps projects, decisions, follow-ups and meeting notes in a workspace of plain files. Because the listing calls it free, it suits her budget. To get it, she opens the marketplace page and uses the "Add to Claude" button.